**`claude --safe-mode`**

`claude --safe-mode` launches a Claude Code session with your customizations disabled.

```bash
claude --safe-mode
```

The disabled items include `CLAUDE.md`; skills, plugins, and hooks; MCP servers; custom commands and agents; custom output styles; custom keybindings; auto memory, workflows, custom themes, and LSP servers; and status line and file-suggestion commands. Authentication, model selection, built-in tools, and permissions work normally. If your organization manages Claude Code, some managed configuration stays on in this mode.